A digital comics reader wants Claude to start editing one more repository, `acme/panel-zoom`. The developer is about to send a request naming only that repository, assuming it will be appended.

Update Bundle Repositories in the Claude Tag API (beta, Claude Enterprise organizations only) replaces rather than appends. A Bundle has a write access list, `repositories`, and a read-only list, `read_only_repositories`, and a request can carry one or both. Any list sent becomes the new list, with order, letter case and repeats ignored. Every entry left out of it is removed, including one that a colleague added in claude.ai. A list omitted from the body stays unchanged.

The developer should first call Get Bundle Repositories, merge the entries to keep with the new one, and send the result:

```json
{"repositories": ["acme/reader", "acme/catalog", "acme/panel-zoom"]}
```

This body leaves the read-only list untouched.